When SPIFFE workloads federate with the Claude API in `discovery` mode, the public URL of the OIDC discovery endpoint has to appear in two places. It must be the `iss` claim in the workloads' JWT-SVIDs, the signed JSON Web Tokens they present, and in SPIRE the server setting `jwt_issuer` puts it there. It must also be the value registered on Anthropic's side, because Workload Identity Federation matches `iss` against a registered federation issuer. The field on that issuer which holds the URL is `issuer_url`.